**I'm new to legacy work. In the Ad hoc stage of Anthropic's code modernization playbook, where does the knowledge about a system live, and why does the technical debt keep growing?**

In the example maturity model in Anthropic's code modernization playbook, an organization at the Ad hoc level has no documentation, no test suites and no transition plans. What people know about the legacy systems exists solely in the heads of experts who are retiring. The playbook ties the growth in technical debt to how teams behave at this lowest level: they add workarounds so that they can avoid touching the core legacy code, and the debt compounds as those workarounds are added.